**Q: Does the datapack-builder skill include some kind of last review before the workbook gets handed over? If so, what does it look at?**

It does. The datapack-builder skill in the investment-banking plugin of Anthropic's financial-services GitHub repository tells Claude to complete a final delivery checklist before delivering a data pack, the Excel workbook of standardized financial data that the skill produces. The checklist has seven groups of items:

1. Structure
2. Data accuracy
3. Formatting of years and numbers
4. Professional formatting standards
5. Content completeness
6. Documentation
7. Final output

The last group confirms that the file is saved to outputs with the proper naming convention and that all quality control checks have passed.